**What the gateway container needs at startup**

A config file at `/etc/claude/gateway.yaml` (read-only), a published port 8080, a healthy Postgres service, and the variables `OIDC_CLIENT_SECRET`, `GATEWAY_JWT_SECRET` and `GATEWAY_POSTGRES_URL` are the inputs. `AWS_ACCESS_KEY_ID`, `AWS_SECRET_ACCESS_KEY` and `AWS_SESSION_TOKEN` are passed through just for local tests, and production replaces them with an instance role. The image is one you build yourself around the `claude` binary. These lines from the Docker Compose service for Claude Code's Claude apps gateway handle the port, mount and start order:

```yaml
    ports: ["8080:8080"]
    volumes: ["./gateway.yaml:/etc/claude/gateway.yaml:ro"]
    depends_on:
      postgres:
        condition: service_healthy
```